A project manager runs a research program in which one colleague makes new molecules, another works with sequence data, and a third tracks materials. She asks whether all three could put everyday questions to their records through Claude, or whether only experiment write-ups are covered.

Revvity Signals AI, a Claude marketplace listing that connects Claude.AI assistants to the Revvity Signals scientific intelligence platform, names a wider scope. The server behind it, the Signals AI MCP Server, enables natural-language interaction with five kinds of content:

- experiments
- compounds
- sequences
- materials
- scientific results

Each of her colleagues' areas appears on that list, as compounds, sequences and materials, alongside the experiments and their results. Natural-language interaction means that people work with this content in ordinary words. The listing attributes the ability to the server's pairing of foundation-model reasoning with scientific intelligence from Signals, ChemDraw, BioDesign and related scientific systems.